**Q: Where do I give my Go MCP server its name and version number?**

You set both when you create the server. In the Model Context Protocol (MCP) Go SDK, call `mcp.NewServer` with a pointer to an `mcp.Implementation` that holds `Name` and `Version`:

```go
server := mcp.NewServer(&mcp.Implementation{
	Name:    "weather",
	Version: "1.0.0",
}, nil)
```

This creates a server named "weather" at version "1.0.0". The MCP tutorial's weather server makes this call first in `main` and passes `nil` as the second argument. The returned `server` value is what you later pass to `mcp.AddTool` to register tools and what you call `Run` on to start serving. Install the package with `go get github.com/modelcontextprotocol/go-sdk/mcp`. The tutorial requires Go 1.25 or higher.